**Which model `model` names when all fallbacks decline**

`model` on a Claude API response tells a developer whose refusal they are reading after fallback has run out of options. Fallback passes a refused request to another model, and if each model in turn declines, the response returned is the refusal from the last one. `model` names that last model. This all-declined case is the most common reason a refusal comes back despite fallback, and the developer can retry on yet another model if the category allows it.